**Design note: one loop for every agent**

The Claude Cookbook recipe "Multi-agent teams under latency pressure and budgets" runs its lead agent and its helpers through the same Python coroutine, `run_agent`. The coroutine is an ordinary Messages API tool-use loop with two additions: the shared team clock is stamped before every API call, and a helper's final text is posted to the lead's inbox when the helper finishes. Tool calls that an agent makes in one turn run concurrently.

The first addition sits at the top of each turn:

```python
for _ in range(max_turns):
    if show_clock:
        line = stamp_elapsed(messages, clock)  # <- addition 1: the clock, before every call
        log(hub, clock, name, f"[clock] {line}")
```

**Why stamp at send time.** `stamp_elapsed` appends a line such as `[elapsed 192s]` to the newest user message. That message is the task prompt on turn one, so the agent knows the elapsed time before acting. Afterwards the line extends the last tool result, next to messages from teammates. Seconds spent waiting on helpers or on a slow tool therefore show up in the number.

**Why stamp at the tail.** The request's top-level `cache_control` turns on automatic prompt caching, which matters once an agent's history fills with tool results. Since the clock line lands at the end, everything before it is normally still a cache hit on the following call.

**What goes back into the history.** The response content, which can include thinking, is stored exactly as the API returned it. The harness owes a `tool_result` only for client-side `tool_use` blocks.